Under 5 minutes, on average, is how fast best-in-class support systems often assign a ticket once a customer has submitted it. Quicker assignment generally leads to faster resolutions and happier customers, and routing with an LLM such as Claude can make it nearly instantaneous. When setting success criteria for ticket routing, this speed is tracked as time-to-assignment.